At a small game studio, the technical director likes to try every new model on the studio's own code before the programmers start using it in Claude Code. Her question for the studio's admin is simple: when a new version comes out, can it stay switched off until she has said yes?

It can, through a Claude Code managed setting called `availableModelsMatch`. The admin sets it to `exact`. That changes how `availableModels`, the list of allowed models, is read: each entry then allows only the version that it names. A new release is not yet named in the list, so it stays blocked until the admin lists it. Anthropic suggests this arrangement for teams that approve each model before it is used. In practice, the director tests a release and approves it, and the admin then adds that version to `availableModels`.